An API version applies to every request that reaches the Claude API. For applications written with the Anthropic C# SDK, the installed `Anthropic` NuGet package determines which one: requests use the API version that was current when that SDK's major version was released. Two projects on different minor releases of the same major version therefore share an API version, since the major version's release is the point of reference. Reaching a new API version takes an upgrade to a new major version.